A developer of a browser-bookmark summarizer currently downloads each saved page with a home-made script and sends the text to Claude. Before deleting the script and letting Claude read the links itself, she fills in her feature inventory, which has a column for each component's data retention status.

The replacement is the web fetch tool, which lets Claude retrieve the full content of webpages and PDF documents. Its status is eligible for zero data retention (ZDR), with restrictions applying to Covered Models, so the inventory entry should record both the eligibility and that restriction.

The version matters too. `web_fetch_20260209` and later use dynamic filtering, where Claude runs code to filter fetched content, and so are not eligible for Legacy ZDR or EFS ZDR by default. The basic version has no dynamic filtering:

```json
{"type": "web_fetch_20250910", "name": "web_fetch"}
```